**Checklist: measuring whether new engineering processes are sticking**

Fiona Fung, Director of Engineering for Claude Code and Claude Cowork, recommended at Code w/ Claude SF 2026 that engineering leaders start tracking three numbers as they roll out changes for agentic coding.

**Is onboarding ramp time going down?** This measures how soon an engineer, a designer or a product manager can start being effective. Fung reported that ramp-up on the Claude Code team was much faster than a year earlier and that engineers shipped real code within their first week.

**Is PR cycle time going down?** Fung called the cycle time of pull requests (PRs) interesting to dig into because it might help identify where a pipeline is struggling to scale. With so much more code being generated, build systems and continuous integration (CI) may sometimes struggle to keep up.

**Are Claude-assisted commits going up?** On her team every commit was Claude-assisted by default. She said, "I don't think I've seen a non-Claude-assisted commit in the last four months." She attached a warning to this number: throughput should not be confused with success, and the real metric measures the thing a team is trying to solve.

A further check has no number attached but needs repeating. The Claude Code team reviewed code under a "trust but verify" norm, with Claude handling work such as style, bugs and tests and humans reviewing where expertise matters. Fung said it is important to keep evaluating that division, since the right balance will go on changing as the models improve and the work that needs humans today might look different with the next model.